**Keep the stack stopped while a tunnel directory is rebuilt**

Storing the connect token again does not mean it is time to start the stack. For a Docker Compose MCP tunnel in Claude Enterprise that lost all of `data/` and has no current backup, the certificates go back first. Both containers are created again only after setup passes or the certificate copy finishes, and that step is skipped if the switch to a setup-added certificate authority (CA) handled it. Have an Owner revoke the old connect token if it was replaced. The whole rebuild opens by creating the directory:

```bash
sudo install -d -m 0700 -o 65532 -g 65532 data
```